A delegated agent in a multiagent Claude Managed Agents session cannot reach more of the web than the agents above it. Suppose the coordinator allows only `example.com`, and a roster agent (one the coordinator can call) allows `example.com` and `arxiv.org` for the same tool. That agent reaches `example.com` alone. Every list on the path to a thread applies at once, including those of intermediate callers and whatever the coordinator currently has. For `web_fetch` and `web_search`, the `allowed_domains` lists combine by intersection and the `blocked_domains` lists by union.